After reading that Anthropic's science tool was moving into Claude, a graduate student in chemistry opened Claude in his browser and could not find it anywhere. He wondered whether he had missed a step.

One step is required. Anthropic's changelog entry of December 2, 2026 explains that Claude Science (beta) is accessed inside Claude once the user adds the Claude Science plugin. With the plugin added, it is reachable in two places: Claude on the web and the Claude desktop app. His plan mattered too, because the entry said the change was rolling out to Pro, Max, and Ultra plans first, with Team and Enterprise plans to follow. For an account that the rollout had reached, adding the plugin was the step that gave access.